An engineer at a wealth management firm is adapting Anthropic's valuation tooling and cannot find where the rules for building spreadsheet formulas and formatting numbers live. She expected them inside the valuation instructions themselves.

The dcf-model skill in the anthropics/financial-services repository, which builds discounted cash flow models, hands that work to another skill: it uses the `xlsx` skill for all spreadsheet operations. The `xlsx` skill supplies four things: standardized formula construction rules, number formatting conventions, automated formula recalculation through the `recalc.py` script, and error checking and validation.

The dependency also sets a bar. Every Excel file that the dcf-model skill creates must follow the `xlsx` skill's requirements, including zero formula errors and proper recalculation. The dcf-model skill then adds its own visual presentation standards on top, so she will find formula and number rules in `xlsx` and the DCF-specific look in dcf-model.